Out of habit, a delivery manager has booked her domain experts for the last month of a mainframe migration, when review has always happened.

Anthropic's article "How to prepare for AI-driven code modernization projects" suggests moving those hours forward. Many of its review rules front-load subject matter expert (SME) hours by engaging SMEs early, which the authors describe as the reverse of the traditional, non-agentic pattern where review happens at the end.

Early time does two jobs. SME feedback tunes the certificate (the conditions every change must meet) and the agentic workflow before the full modernization begins. SME sign-off on sample outputs also becomes further justification for a lighter review path where there is high confidence. She would therefore schedule the experts for the design and sample review stages rather than reserving them for the end.